Short agent sessions give history management little to work with. Anthropic's 20-issue triage run, on an earlier Claude model without preserved thinking, gained little or nothing from context editing, compaction or a prune in the agent's code. The long run told another story, with savings of 32% from compaction and 39% from the prune, a technique to avoid on models with preserved thinking. Session length is therefore the thing to check before adopting the Claude API's context lifecycle levers.